**Verifying bearer tokens on a lazy-authentication server**

Real token verification for a Claude connector's MCP server takes one of two forms. With JWTs, the server confirms the signature, compares `iss` with its authorization server, compares `aud` with the `resource` value in its protected resource metadata, and checks `exp`. Alternatively, it uses RFC 7662 token introspection against the identity provider. The TypeScript example for lazy authentication ships only a stub at this point:

```ts
const token = extractBearer(req);
const authed = await isTokenValid(token);
```

Either method goes in place of the stub `isTokenValid()`. A failed check must yield `false` rather than throw, since throwing produces a `500` even for public tools.